Rootless podman or buildah, a nested bubblewrap, a browser's namespace sandbox and `unshare -r` in a build script all need to create their own user namespaces. On Linux, a command inside Anthropic Sandbox Runtime (srt) cannot do so by default. The boolean that permits it is `allowNestedUserNamespaces` (default false), and the README limits its use to commands that must sandbox themselves in this manner. There is a cost: neither the `denyWrite` list nor the mandatory denies should be relied on to hold against a command that runs with it. The configuration handed to `wrapWithSandbox` can enable it for one command alone.